**`null` in `attestation` as audit evidence**

A `null` `attestation` in the Claude Compliance API Security posture response is not proof that a control went unattested. The response never shows three groups: every Failed attestation, Completed attestations on automatic controls, and attestations of any value on information-only controls. A control in one of those groups has the same `null` in this field as a control that nobody attested to. The Activity Feed also records attestations of the omitted kinds, which makes it the place to check them.